**Troubleshooting tool setup after moving from the Messages API to Claude Managed Agents**

These entries apply to Claude Managed Agents, in beta under the header `managed-agents-2026-04-01`. Field names use the Python SDK spelling.

**There is no request on which to put the domain allowlist.**
Web tool settings are no longer passed with every call. The fields `allowed_domains`, `blocked_domains`, `max_content_tokens` and `user_location` match their Messages API counterparts, but you set them a single time on the `web_search` and `web_fetch` entries in the `configs` array of the agent toolset. Java and PHP use camel case, such as `allowedDomains`. C# and Go capitalize the names, as in `AllowedDomains` and `Configs`.

**`max_uses`, `citations` or `cache_control` has no matching setting.**
Managed Agents does not offer these three fields for web search or web fetch. Leave them out of the migrated configuration.

**A custom tool's code is never executed.**
Automatic execution in the sandbox applies to built-in tools only. A custom tool is one you declare with JSON Schema and implement yourself. Your client must watch the session's event stream and run the tool when an `agent.custom_tool_use` event arrives.

**The old sandbox is still being provisioned for generated code.**
That step belongs to the Messages API design, where you supply a place to run agent-written code. The session sandbox now handles bash, file operations and code execution.

**A step doesn't match what you see on Amazon Bedrock.**
Managed Agents is in beta on Bedrock, but some of the general migration guidance doesn't apply there as written. Consult the guidance on Claude Managed Agents for Amazon Bedrock.